Valuation charts cannot be drawn without their numbers: chart 28 needs a discounted cash flow (DCF) sensitivity matrix, 29 the DCF calculation details, 30 and 31 comparable companies data, and 32 the valuation ranges, all from Task 3. The Excel financial model from Task 2 must likewise supply product revenue for 03, geographic revenue for 04, historical plus projected financials for 02, 10, 11 and 12, operating metrics for 13 and Bull/Base/Bear scenarios for 14. Checking all this up front is part of input verification in Task 4 of Anthropic's initiating-coverage skill.